Cost savings come after tuning in Anthropic's single-agent-loop-kit: Step 5, Upkeep, says to wait until the agent's design has stopped moving before trimming. At that point the work is to profile where the tokens go and review the proposed savings, which arrive one change at a time. The command that the kit names for profiling tokens and proposing those savings is:

```
/claude-api cost-optimize
```